Since spring, Amara has been reviewing drafts and fixing examples for a Model Context Protocol (MCP) Working Group. She wants to be counted when the group checks whether enough people are present to decide something, and asks what it takes.

That standing is called WG Member, the level counted for quorum in Working Groups. SEP-2149 (MCP Group Governance and Charter Template, a Final process proposal created 2025-01-15) lists four requirements, which also apply in Interest Groups that adopt this tier:

1. Sustained participation over 3 months.
2. Meaningful contributions: code, spec text, reviews or documentation.
3. Nomination by an existing WG Member or Lead.
4. No objections from Leads, Core Maintainers or Lead Maintainers within 7 days.

Amara's reviews count as contributions. Once she has 3 months of participation, she needs a current WG Member or Lead to nominate her, followed by 7 days without objection.